**Q: I made the ECS task and execution roles for Claude apps gateway, then we switched to EKS. The pods just use those roles for Bedrock, right?**

No. On Amazon EKS, Claude apps gateway obtains its Amazon Bedrock credentials through IRSA (IAM Roles for Service Accounts), not through the ECS roles. IRSA needs a role whose trust policy federates on your cluster's OIDC provider and is scoped to the gateway's Kubernetes service account, `system:serviceaccount:claude-gateway:gateway`. That is the account named `gateway` in the `claude-gateway` namespace.

You don't have to assemble this by hand. One `eksctl create iamserviceaccount` command does three jobs: it creates the role, attaches the policies that you pass to it, and annotates the Kubernetes service account with the role's ARN.